**Procurement asked whether we want Foundry "hosted on Anthropic" or "hosted on Azure". We lean on the effort parameter a lot. What changes?**

The choice of models changes. Microsoft Foundry (hosted on Anthropic) lists 18 models for effort, the setting for how many tokens Claude spends responding. Microsoft Foundry (hosted on Azure) lists only seven: Claude Opus 5.5, Claude Opus 5, Claude Opus 4.8, Claude Sonnet 5.6, Claude Sonnet 5.5, Claude Sonnet 5 and Claude Haiku 5.5.

Claude Opus 5.6, the Claude Fable models and Claude Mythos 5.2, 5.1 and 5 are among those listed only on the Anthropic hosting.

What stays the same is the API. Both hostings list effort for the Messages API only, where you set `output_config.effort`; neither lists it for Managed Agents.